**Questions new users ask about Claude Code in VS Code**

*What can I do with the extension?*
Once it is installed and you have signed in, it lets you chat with Claude, add files, and switch models. You can review Claude's edits and undo them, manage sessions, and connect MCP servers, plugins, and Chrome.

*Do I have to tell Claude what I'm looking at?*
By default, Claude in the extension sees two things without extra steps: which file you have open and the text you select in it.

*Where do I change the model?*
The prompt box, which sits at the bottom of the chat panel and is where you type to Claude, shows the model name. Clicking that name lets you change the model and how much it thinks.

*How do I control when Claude asks before acting?*
The prompt box also shows a mode name, such as **Auto**. Click it to choose when Claude asks for permission.

*Where do I switch accounts?*
Click **/** in the prompt box. It opens the command menu, which handles switching accounts along with running commands and changing settings.

*What do the plus sign and the arrow do?*
The **+** attaches a file, and the arrow sends your prompt. While Claude works and the prompt box is empty, the arrow turns into a **Stop** button for the response, though background work that Claude started can keep running after you click it.